**Q: Will I be told if the target shifts partway through a /math-proof:siege run?**

Yes. In this Claude Code skill from the math-proof plugin, the goal is the headline claim in the run's ledger. When the plan judge replaces it, raises it or comes back to an earlier goal, its reply contains a sentence beginning "Goal change:". If the `ledger.py` check then accepts that plan with a WAVE or CONCLUDE verdict, the skill has Claude quote the sentence to you as one line and record the same line in `state.md`. The line is a notice, not a question. It is sent in the same message as the next tool call, because a message of text alone would end the turn.